**Presenter's script: a short live demo of Claude Managed Agents**

Prepare an agent and an environment beforehand, since a session can be started from the shell only once both exist. Have the `ant` CLI ready.

**Scene 1.** Say: "I'm giving the CLI two IDs and a title." Point out `"status": "running"` and the session `id` in the output.

```bash
ant beta:sessions create \
  --agent agent_011CYm1BLqPXpQRk5khsSXrs \
  --environment-id env_01595EKxaaTTGwwY3kyXdtbs \
  --title "Summarization task"
```

**Scene 2.** In a side pane, start the stream, substituting the `id` you just received. Say: "Each event will be written to stdout as it arrives, so we can watch the session run."

```bash
ant beta:sessions:events stream \
  --session-id session_01JZCh78XvmxJjiXVy3oSi7K --format jsonl
```

**Scene 3.** Send the request. Say: "My sentence is wrapped in a `user.message` event with one text block."

```bash
ant beta:sessions:events send \
  --session-id session_01JZCh78XvmxJjiXVy3oSi7K \
  --event '{type: user.message, content: [{type: text, text: "Summarize the benefits of type safety in one sentence."}]}'
```

**Scene 4.** Wait until the agent has replied, then print the readable version: the user's message first, the agent's reply second.

```bash
ant beta:sessions:events list \
  --session-id session_01JZCh78XvmxJjiXVy3oSi7K \
  --type user.message --type agent.message \
  --transform 'content.0.text' --raw-output --format auto
```

**If someone asks** whether this shows complete messages, explain that the transform keeps only the text of each message's first content block.